**Q: Only want the old sessions on my laptop, none of my claude.ai chats. Must I still sign in?**

No. In step 1 of the import wizard in Claude Desktop on third-party (3P), click **Skip this step** instead of **Continue**. Step 1 covers claude.ai chats and projects, so skipping it leaves them out. Step 2, **Claude & Code**, handles tasks and Code sessions already on your machine from an earlier Claude Desktop install.

There is one exception. If your administrator lists permitted claude.ai organizations with `allowedOrganizationUuids`, the wizard's option to import earlier sessions on this computer is turned off, and signing in to a listed organization is the only way to import.